The Activity Feed, part of the Compliance API, has two gaps when it comes to plugin archives fetched through the Claude Enterprise Plugins API. It never records a download of an organization-owned plugin's archive. For a member-owned plugin it can record one, but `GET /v1/organizations/plugins/{plugin_id}/versions/{version}/content` returns the files even if the feed records nothing. The feed therefore cannot serve as a full log of these downloads.